The post-upgrade check for self-hosted Claude Managed Agents, on Kubernetes or Docker Compose, is a test session in which you ask the agent to run a command. Success means that your clients can resume sending messages and that you can finish changes held back for the upgrade, such as replacing exposed secrets. If the new release doesn't start, or the command doesn't run, troubleshoot the upgrade. A rollback comes next if you can't fix the cause.